Suppose a company holds two Azure subscriptions on Microsoft Foundry. The first called a certain deprecated model in December 2026, and the second never called it. The model retires on February 22, 2027 for the first and on January 22, 2027 for the second, because the later date was reserved for subscriptions with requests sent before January 22, 2027. Anthropic set this rule in its November 23, 2026 deprecation notice for Claude Opus 4.5, whose model ID is `claude-opus-4-5-20251101`.